Section 9.4.9, Exploratory Analyses, of the NIH/FDA clinical protocol template used by the clinical-trial-protocol skill in Anthropic's anthropics/healthcare repository gives two instructions. The first sets a limit: "Exploratory analyses cannot be used as confirmatory proof for registration trials." The second concerns planning: every exploratory analysis that the investigators plan should be specified in the protocol.